**Tool runner and thinking blocks**

The tool runner on Claude Platform returns `thinking` and `redacted_thinking` blocks along with tool results, so code that uses it doesn't have to resend them by hand. Those blocks matter because Claude is continuing the same response after a tool call and needs the reasoning that produced the call. An application that runs its own loop against the Claude API takes on this job: it sends the entire assistant message back, with every thinking block in its original order.